After a merger, a school-timetabling company has one product on Google Cloud and another on Microsoft Azure. An engineer is asked to list the ways that each product could reach Claude within its own cloud, and who runs each one.

Google Cloud has two entries with nearly identical names. Claude Models on Google Cloud (Anthropic managed) is operated by Anthropic, while Claude Models on Google Cloud (Google managed) is partner-operated. The words in parentheses are part of the name and decide which platform is meant. On Microsoft Azure, Claude is offered through Microsoft Foundry, which is an Anthropic-operated platform.

The engineer's list therefore has three rows: two for Google Cloud and one for Azure. Feature availability varies by platform, so each row should be checked against that platform's own page for features and timing.